A backend developer has a working Python function that queries Wolfram Alpha, but his Claude API requests say nothing about it, so Claude has no way to ask for it. What he needs is a tool definition: a name, a description and an input schema passed with the request. The Claude Cookbook recipe "Using the Wolfram Alpha LLM API as a tool with Claude" (April 3, 2024) defines one:

```python
tools = [
    {
        "name": "wolfram_alpha",
        "description": "A tool that allows querying the Wolfram Alpha knowledge base. Useful for mathematical calculations, scientific data, and general knowledge questions.",
        "input_schema": {
            "type": "object",
            "properties": {
                "search_query": {
                    "type": "string",
                    "description": "The query to send to the Wolfram Alpha API.",
                }
            },
            "required": ["search_query"],
        },
    }
]
```

The only parameter is `search_query`, a required string. He passes the list as `tools=tools` to `client.messages.create` in the Anthropic Python SDK.